A junior equity research associate has confirmed which quarter a retailer just reported and wants to know what the agent will collect before it drafts anything. In Anthropic's financial-services GitHub repository, the earnings-reviewer plugin includes an earnings-analysis skill, and Step 2 of its workflow, "Gather Earnings Materials", covers this. It tells Claude to search for and open the actual documents for the confirmed latest quarter and not to rely on training data, which the workflow calls outdated.

The materials fall into three groups. Primary materials are required: the press release, the SEC filing and the call transcript. Supplemental materials, such as the investor presentation, are gathered if available. Reference materials, such as prior-period results and consensus estimates, are collected for comparison.